After the latest release, Ingrid, a product manager at a meal-kit service, hears that chat replies feel slower. Her developers replaced one Messages API request with a workflow on Claude Platform: a first request to Claude sorts the ticket, and their code then sends a second request that writes the reply.

The delay is expected. The second request can't start until the first one finishes, so customers wait longer than they did with a single request. A team accepts that wait in order to get more accurate replies, and the accuracy can't be assumed. A test has to show it.

Ingrid asks the developers for an eval, a test with real inputs and a way to grade the output. They run real tickets through the workflow and grade the replies against the team's written definition of a good one.